**`tunnel-setup` already exists in my cluster with a stale value. How do I load a new Claude Enterprise MCP tunnel setup token over it on Helm?**

Delete the Secret and create it again. If it holds the wrong credential, write down which credential that is before you delete anything. Then run these commands and paste the token when prompted:

```bash
kubectl -n mcp-tunnel delete secret tunnel-setup --ignore-not-found
(
  printf 'Setup token: '; read -rs TOKEN; echo
  [ -n "$TOKEN" ] && printf %s "$TOKEN" |
    kubectl -n mcp-tunnel create secret generic tunnel-setup \
      --from-file=setup-token=/dev/stdin
)
```

Success looks like `secret/tunnel-setup created`. An install with a different install name uses that name wherever `mcp-tunnel` appears. For a research preview tunnel, the procedure holds only from release 3.0.0 onward.